Finding an outreach conversation and reading it from Claude is covered by five tools. Three are named for a kind of conversation: those to reply to (`get_conversations_to_reply`), unread ones (`get_unread_conversations`) and favourites (`get_favourite_conversations`). Search has its own tool, `search_conversations`, and messages have `get_conversation_messages`. The extension that supplies these tools to Claude is La Growth Machine, named after the multichannel sales outreach platform it connects to.